A participant signs the consent form on Monday, develops a rash on Wednesday, and is due for a first dose on Friday. The study coordinator wonders whether the rash counts against the study drug and when the tracking of health problems officially starts. The Step 4 guidance of Anthropic's clinical trial protocol skill, which Claude follows when writing protocol Section 8.3.4, allows two starting points for collecting adverse events (AEs): the time of informed consent or the first dose of study intervention. The protocol must state which one applies, so the coordinator looks there first. For the gap between the two, the guidance is specific: AEs that occur after consent but before the first dose are captured as baseline conditions, that is, as medical history. The Wednesday rash is recorded that way.